A speechwriting tool doesn't want to waste the three paragraphs that Claude produced before refusing. It appends them as an assistant message, adds the refusal's token, and sends everything to a fallback model. The Claude API rejects it:

```text
fallback_credit_token: request body (including render-shaping fields such as tool_choice/thinking) does not match the original refused request
```

The developer confirms that fields, earlier messages and betas are unchanged, which leaves the appended text. With fallback credit (beta, `fallback-credit-2026-07-01`), which credits a retry for the first model's cache reads, this same error appears when the added partial response doesn't match or isn't accepted.

The token may still be usable. Resend the request without the assistant message and keep the token on it. This has to happen within the token's 5-minute lifetime.